**How does my client find out *why* a Claude Managed Agents agent went quiet? The stream says idle and nothing more happens.**

Look at the `stop_reason` attached to the `session.status_idle` event, since it carries the explanation. An idle session is in one of three situations:

- The agent finished its current task and is waiting for a `user.message` before it continues.
- The agent is blocked on your client, which owes it either a `user.custom_tool_result` (the output of a custom tool call) or a `user.tool_confirmation` (your approval or denial of a paused tool call). This case shows `stop_reason: requires_action`.
- The session reached its budget cap and was paused.

Each situation calls for a different response, so branch on `stop_reason` instead of handling every idle the same way.